**Q: Can I put the OTLP endpoint in Claude Code's server-managed settings and the other telemetry variables in our MDM policy?**

Splitting them won't work, because Claude Code treats telemetry variables in managed settings as a single unit. That unit contains:

- The `OTEL_EXPORTER_OTLP_*` exporter keys
- The `OTEL_LOG_*` content-capture toggles
- `OTEL_LOGS_EXPORTER`
- The beta tracing variables `ENABLE_BETA_TRACING_DETAILED` and `BETA_TRACING_ENDPOINT`

The whole group follows the highest managed source that sets any of them. Server-managed settings from the claude.ai console rank above MDM and managed settings files, so an endpoint set there leaves the MDM telemetry values unused. This is an exception to the per-variable `env` merge in v2.1.223 or later, and it ensures an exporter endpoint from one source never pairs with credentials from another.